# Interview prep: GUI automation on Claude Platform, with model answers

**Prompt.** "A logistics firm has two chores for Claude. One is booking pickups on carriers' websites. The other is copying each booking into a decades-old dispatch program that has no API. Which Anthropic tools would you pick?"

**Weak answer.** "Computer use for both, because it can do anything."

The claim has a basis. The computer use tool (`computer_toolset_20260801`) runs a full desktop: Claude is shown screenshots and responds with mouse and keyboard actions, so it can operate any application that a human can, and it subsumes most other tools. What the answer misses is the cost. Computer use is the slowest option, since a fresh screenshot is typically needed after each batch of actions, and narrower tools are preferred wherever they cover the job.

**Strong answer.** "I would split the work by where it happens. Booking stays inside webpages, so the browser use tool (`browser_toolset_20260801`) is the closer fit. The dispatch program is legacy software without an API, which nothing narrower can reach, so that part goes to computer use."

**Follow-up.** "What does browser use add?"

It is built for filling forms, reading page content and working across tabs. The firm's application drives a browser it controls and hands back screenshots or page state. Claude then combines clicks and typing with page-aware member tools, so it can act on an element reference instead of relying on pixel coordinates alone.

**Follow-up.** "When else is computer use justified?"

Two further cases are visual verification steps and workflows that span multiple desktop applications.